A nightly report at a retail chain shows exactly 20 Slack channels configured for Claude, though Diego, who maintains it, knows that his team set up far more.

Nothing is missing; the report reads only the first page. List requests in the Claude Tag API, the beta API with which Claude Enterprise organizations manage Claude in Slack, return 20 items by default. Each response has a `next_page` value. Diego saves it as `NEXT_PAGE` and passes it back in the `page` parameter:

```bash
curl \
  "https://api.anthropic.com/v1/organizations/claude_tag/slack_channels?slack_workspace_id=T01ABCD2EFG&page=$NEXT_PAGE" \
  -H "x-api-key: $ANTHROPIC_API_KEY" \
  -H "anthropic-version: 2026-10-21" \
  -H "anthropic-beta: experimental-claude-tag-2026-10-21"
```

His script repeats the request with each new value and stops when `next_page` is `null`. The list of workspaces, `GET /slack_workspaces`, pages the same way.